Every new dependency at a bicycle-repair app gets a short entry in the team wiki, and the template includes a data handling line. Oksana is writing the entry for a planned change: answers about derailleur adjustment will show the service-manual sentences that they rest on.

The Claude Platform feature for this is citations. Through the Messages API, it returns the exact passages that support each claim. Oksana enables it by setting `"citations": {"enabled": True}` (Python SDK syntax) on each `document` block.

Her data handling line needs two statuses. Citations are eligible for zero data retention (ZDR), with restrictions that apply to Covered Models. Citations are also eligible for HIPAA readiness. She writes "ZDR: Eligible (restrictions apply to Covered Models). HIPAA: Eligible." The parenthetical stays in the entry because the ZDR eligibility comes with that condition.